Tier 2 (Commitment to Full Support) is the middle level of the Model Context Protocol (MCP) SDK tiers. A Tier 2 SDK must reach an 80% conformance test pass rate, implement new protocol features within 6 months, triage issues within a month and resolve critical (`P0`) bugs within two weeks. It needs at least one stable release, basic documentation covering core features and a published dependency update policy. It must also publish either a plan toward Tier 1 or an explanation for remaining in Tier 2.